**Where an admin looks when pull requests get no approval check**

To learn whether Approvals has been turned off, an Owner or Claude Ship admin reads the **Approvals** column and the **Approve** row on **Organization settings > Claude Ship**. To confirm that the Claude GitHub App is linked and has access to the repository, the admin opens **Organization settings > Git providers** at claude.ai/admin-settings/source-control. The admin also confirms that the Claude organization meets the availability conditions. These three checks address a missing **Claude Approvals** check on a GitHub pull request.